# How to upgrade the TypeScript Bedrock SDK from 0.34.0 to 1.4.0

`@anthropic-ai/bedrock-sdk` is Anthropic's TypeScript SDK for Claude on Amazon Bedrock. An app that moves from version 0.34.0 to 1.4.0 passes through several releases that changed behavior. These steps take them in release order.

**1. Decide about tracing.** Version 0.35.0 (2026-10-14) added native OpenTelemetry tracing. If your app registers a global tracer provider, the SDK creates spans with it after the upgrade, and those spans are exported with the rest of your traces. Requests also get trace context headers from the global propagator. To turn tracing off, pass `openTelemetry: false` to the client or set the environment variable:

```sh
export ANTHROPIC_OPEN_TELEMETRY=false
```

**2. Search for user profile access.** Version 0.36.0 (2026-10-20) made the `AnthropicBedrock` client throw an `AnthropicError` when code reads `userProfiles` or `beta.userProfiles`, because that client doesn't serve user profiles. Remove those reads. In the same release, the other client, `AnthropicBedrockMantle`, began sending `user_profile_id` in the request body of Messages and token counting requests.

**3. Treat 1.0.0 as a breaking release.** Version 1.0.0 (2026-10-21) added support for the new API version 2026-10-21, and its release notes marked that addition as a breaking change. Test your app's requests before deploying any 1.x version.

**4. Adopt the additions you need.** Version 1.1.0, released one day later on 2026-10-22, added support for message threads. Version 1.4.0 (2026-12-16) added support for token counting on the Bedrock client.